**`--renew-before` shows a default of `0`. I take that to mean the MCP tunnel cert is left alone until the day it expires?**

It works the other way round. For `setup renew-cert`, the certificate renewal command of MCP tunnels on Claude Platform (research preview), `0` means always renew. Each run with the default produces a new server certificate, however much validity the current one has left.

The flag is a skip threshold. Give it a duration, and the command skips renewal whenever the existing certificate has more than that duration remaining. With `--renew-before=720h`, for instance, a certificate with 45 days left stays in place, because 45 days is above the 30-day threshold.